**Q: We're a small team with a few people and a few agents. Is sharing in Meko all or nothing, and is it only agent to agent?**

Neither. Meko, a data-persistence plugin in the Claude marketplace, lets users share selectively, so a user chooses what to pass along. Two kinds of material can be shared this way: agent memory and knowledge base documents. The teammates on the receiving end can be AI agents or humans, which fits Meko's description of itself as a platform for hybrid teams made up of both. The aim Meko's listing gives for the feature is that everyone can work together and learn from each other.